**Q: Surely the SDK fallback middleware and the `fallbacks` field are the same mechanism with the same retry rules?**

They are two separate ways of falling back after Claude refuses a request. Client-side fallback is middleware in the Claude SDKs, and it follows retry rules that belong to the middleware. Server-side fallback is something you request from the Claude API through the `fallbacks` field, which is governed by its own set of rules, including how each attempt's settings resolve. Knowing one set doesn't tell you the other. For the middleware's retries, use the Client-side fallback reference. For the field, use the Server-side fallback requests reference.